Halting a run from Linear without spawning a new one takes special handling, because Linear's Stop uses the same `prompted` event type as a prompt, distinguished by `signal: "stop"` on its activity. Anthropic's Linear bridge quickstart for Claude Managed Agents looks up the Claude session tied to that Linear session, makes a best-effort attempt to end it with a `user.interrupt` event, and replies "Stopped." Partial output from the cut-off run is not posted by the idle webhook. The session lookup and interrupt live in `src/agent.ts`.